Two details about MCP tunnels on Claude Platform are worth recording before a build begins. The feature, which connects a workspace to private Model Context Protocol (MCP) servers, uses the beta header `mcp-client-2026-11-21`. It is also not eligible for zero data retention (ZDR), a status noted together with its research-preview stage on the Claude API.